Hércules Gimenes, Software Engineering Lead on Brex's Product AI team, described Claude Code, Anthropic's agentic coding solution, as a change in the engineer's role. "Claude Code offers a mindset shift," he said. "Instead of being in the driver's seat, you're the reviewer of the changes that Claude introduces. You're guiding the vision and direction." Anthropic's October 2025 article on Brex says this redefined what "writing code" means at the company, with engineers concentrating on architecture and problem-solving instead of implementation details.